**Q: Right after Claude Desktop updated, my session sat there for a bit before starting. It used to start immediately. What is it waiting for?**

Most likely it's waiting for Claude Code to download. Claude Desktop v6.6395.0 (2026-11-17) changed sessions so that, after an app update, they wait for the Claude Code download. Before that release, a session could start a much older copy of Claude Code that had been left on the computer.

Third-party deployments behave a little differently. In those, only Code sessions wait for the download, and an older copy of Claude Code still starts if the download doesn't finish in time.